The Zoom Video SDK for Linux guide, part of the partner-built Zoom plugin in the GitHub repository anthropics/knowledge-work-plugins, compares two graphical user interface frameworks for apps built on the SDK: Qt and GTK. It describes Qt as cross-platform across Windows, Mac and Linux, drawing video with QPainter + QImage and handling threading through Qt signals/slots. GTK is described as Linux-focused. Its video rendering uses SDL2 + Cairo, and its threading relies on the Glib main loop.